# Four kinds of bundled files in sample Claude Code skills

A custom Claude Code skill is a folder under `.claude/skills/` with a required `SKILL.md` and optional supporting files. The skills reference of the claude-automation-recommender skill, part of the claude-code-setup plugin in anthropics/claude-plugins-official, gives sample skills that bundle different kinds of material.

| Skill | Purpose | Bundled files | Role of the files |
|---|---|---|---|
| `gen-test` | Generates tests for a file following project conventions | `examples/unit-test.ts`, `examples/integration-test.ts` | Patterns to follow |
| `new-component` | Scaffolds a React component with tests and a Storybook story | Three files in `templates/` | Templates to fill in |
| `pr-check` | Reviews a pull request | `checklist.md` | Criteria to review against |
| `setup-dev` | Onboards new developers | `scripts/check-prerequisites.sh` | Script to run |

**Examples.** The `SKILL.md` in `.claude/skills/gen-test/` links to its two example files as the expected patterns for unit and integration tests.

**Templates.** The `new-component` skill generates from `component.tsx.template`, `component.test.tsx.template` and `component.stories.tsx.template`. Claude is told to put the PascalCase name in place of `{{ComponentName}}` and the kebab-case name in place of `{{component-name}}`.

**A checklist.** The sample `checklist.md` has five items. It asks whether tests were added for new functionality, whether the code is free of console.log statements, whether error handling includes user-facing messages, whether API changes are backwards compatible, and whether database migrations are reversible.

**A script.** The `setup-dev` skill begins with `bash scripts/check-prerequisites.sh`. It continues with `npm install`, `cp .env.example .env`, `npm run db:setup` and `npm test`, and it ends by telling Claude to report any issues encountered.

All four skills set `disable-model-invocation: true`, which means that only the user can invoke them.